# Anatomy of an access_policies statement

The Claude Office add-in reads a setting called `access_policies`, a JSON array of statements that allow or deny features. The claude-for-msft-365-install plugin in the anthropics/financial-services repository documents its grammar:

```
statement   := { effect, action, resource? }
effect      := "allow" | "deny"
action      := <slug> | [ <slug>, ... ]          # feature slugs; unknown -> skipped + reported
resource    := { type, identifiers: [identifier, ...], description? }
type        := "open_file" | "uploaded_file"    # the extension point
identifier  := { type: "mip_label_guid" | "mip_label_name" | "file_path", <one operator> }
```

A slug is the short name of a feature, and `action` takes either one slug or a list. Slugs the add-in does not recognize are skipped and reported, so the setting is forward-compatible. The resource is optional.

Identifiers say which documents a resource covers, by Microsoft Purview sensitivity label GUID, by label name, or by path. Each carries exactly one of four operators. `equals` and `startsWith` take strings, as does `endsWith`, which applies to `mip_label_name` alone. `exists` takes a boolean: `true` means any label and `false` means unlabeled. A `mip_label_guid` identifier accepts only `equals`, compared without regard to case, and `exists`. A `file_path` identifier accepts only `equals` and `startsWith`.

Evaluation follows a few rules. Statements are combined with OR, and so are the identifiers inside one resource. When a `deny` and an `allow` both match, the `deny` wins. Writing the first `allow` for a given `(action, resource type)` pair switches that scope to default-deny. A resource whose `identifiers` array is empty matches nothing, so it needs at least one entry. The `description` field takes no part in matching; it is plain prose that appears in UI copy and telemetry.